The back end of a hardware store's repair-advice chat rewrites customer messages before sending them, adding lines such as "now open the plumbing guide". The developer believed that uploaded guides would sit idle without that nudge.

With Agent Skills on the Claude API, the choice is the model's. A Skill is a folder of instructions, scripts and resources. When a Messages API request to a supported model such as `claude-opus-5-6` lists Skills in the `container` parameter, the name and description of each one appear in the system prompt. The model then loads and uses a Skill automatically when it is relevant to the request, and it loads the full instructions only when they are needed.

The developer can drop the rewriting step, list the plumbing, wiring and painting Skills under `container["skills"]`, and include the required code execution tool. Including unused Skills affects performance, so the list should stay relevant.